**What a session fork is for in the Claude Agent SDK**

A session fork in the Claude Agent SDK is the way to try an alternative approach without giving up the original thread. Take a session in which the agent analyzed an auth module and suggested refactoring it to use JWT. Forking that session and asking the fork to outline how OAuth2 would work opens a second line of inquiry that starts with the earlier analysis already in its history. The original session can still be resumed to continue down the JWT path.